An agent that needs a memory store has one environment type open to it on Claude Platform on AWS. Pairing the store with a cloud environment works the same way it normally does in Managed Agents. Pairing it with an environment that the team hosts itself fails early, because the service rejects the request when the session is created. The deciding question during design is therefore whether the session will run on a cloud environment or a self-hosted environment.